Before his team installs an add-on for advertising analysis, an operations lead at a small agency wants to know whether anyone has confirmed who built it. The Claude marketplace answers this through the developer tier shown on a plugin's listing.

For Ads Reporting & Optimization - Automations.app, a plugin with 18 read-only skills for cross-channel ads reporting and related analysis, the developer tier is Verified. Verified plugins come from developers whose identity Anthropic has verified. The listing names Automations.app as the maker, so the lead can tell his team that Anthropic has verified the identity of this plugin's developer. That definition speaks to the developer's identity, which is the question he asked. He finds the tier on the listing alongside the maker's name and the categories, Marketing and Finances.